**Q: Simple agent on Claude Managed Agents, type `multiagent_20261001`, small tasks only. Should I just ignore the workflows setting?**

Ignoring it leaves the feature on. Simple agents should have dynamic workflows off, but in Managed Agents (beta) the `multiagent_20261001` type enables them when you create the agent without `workflows` or with `workflows: null`. For this type, leaving them off means saying so:

```
workflows: {"type": "disabled"}
```

Workflow runs are suited to work with many pieces, such as hundreds of documents, and each agent in a run uses tokens. A small-task agent has no such work to split. Once you've disabled workflows, updates that omit the field keep them off, while an update sending `workflows: null` turns them back on.